A security team that wants an agent to threat-model C code, search it for memory-safety bugs, and turn the findings into a structured, triaged report has a worked example to follow, provided it is authorized to assess the code in question. That authorization is required for any real target. The example is built in Python on the Claude Agent SDK and sets its model with one line:

```python
MODEL_NAME = "claude-opus-4-7"
```

It appeared in the Claude Cookbook on April 22, 2026, under the title "The vulnerability detection agent".